# Moving a Claude API client from an Azure VM to Container Apps

A summarization service runs on a VM and authenticates to the Claude API with Workload Identity Federation: it obtains a Microsoft Entra JWT for its managed identity and exchanges that JWT with Anthropic. The team is moving it to Container Apps.

**What stays.** Both platforms use a managed identity, as do VM Scale Sets, App Service and Functions. A move to Azure Kubernetes Service (AKS) would instead call for Entra Workload Identity. Even then, the token shown to Anthropic would carry the tenant-specific Entra issuer and the managed identity's object ID in `sub` and `oid`, since the two paths differ only in how the token is obtained.

**What changes.** The VM code calls the Azure Instance Metadata Service (IMDS), and Container Apps cannot reach IMDS. Three values need replacing:

| | VMs, VM Scale Sets | App Service, Functions, Container Apps |
| --- | --- | --- |
| URL | `http://169.254.169.254/metadata/identity/oauth2/token` | the value of the `IDENTITY_ENDPOINT` environment variable |
| Header | `Metadata: true` | `X-IDENTITY-HEADER`, set to the value of `IDENTITY_HEADER` |
| `api-version` | `2018-02-01` | `2019-08-01` |

**What to add.** Suppose the container app will hold two user-assigned identities. The token request then needs `client_id=<IDENTITY_CLIENT_ID>` to pick one, and Azure recommends sending it always. Leaving it out has two possible results. With a system-assigned identity enabled on the resource, the request quietly returns a token for that identity, and the token then misses the `oid` match in the Anthropic federation rule. With no system-assigned identity, the request fails outright from the moment the second user-assigned identity is attached.